# How to register an OpenTelemetry collector with the Claude API

A telemetry destination tells the Claude API where to export an organization's OpenTelemetry spans. Create one with the beta organization endpoint `POST /v1/organizations/telemetry_destinations`.

**1. Prepare the base URL.** `endpoint_url` is the base of your collector's OTLP/HTTP endpoint. It needs the `https` scheme and a hostname; IP addresses are refused. If you write a port, it has to be 443. Leave out any query string, fragment, or username and password, and stay within 2,048 characters. A path prefix such as `/otlp` is fine, but stop before `/v1/traces`: the API adds that per-signal path itself when it delivers, unless you set `traces.endpoint_url`.

**2. Build the body.** Only `endpoint_url` and `workspaces` are required. You can add `display_name` (a human-readable label of 1 to 255 characters), `headers` and `traces`. Omitting `traces` gives every trace setting its default.

```json
{
  "endpoint_url": "https://gateway.example.com/otlp",
  "workspaces": { "type": "all" },
  "display_name": "Main collector",
  "headers": { "authorization": "Bearer <collector-token>" }
}
```

With this body, traces are posted to `https://gateway.example.com/otlp/v1/traces`.

**3. Keep your own copy of the header values.** The `headers` map is sent with every delivery and typically holds the collector's authentication header. Its values are write-only. The API never returns them, and a read shows only `header_names`, here `authorization`.

**4. Save the ID.** A successful call returns a `BetaTelemetryDestination` with `type: "telemetry_destination"` and an `id` that starts with `tdst_`.